**How to write the prompt for a per-case eval auditor**

When the case set of an eval for a Claude API application grows beyond a few hundred items, a per-case LLM auditor can check it: one isolated model call per case. The cost is roughly N cheap-model calls for N cases, so get the eval owner's agreement first.

1. Supply three inputs: the case's prompt, its reference (gold) answer, and a description of how the grader reaches pass or fail.
2. Ask for restraint, so that only reasonably confident flags are raised.
3. List the seven flags and fix the output shape. Adapt the field names to the eval's schema.

```
You are auditing a single case from an evaluation suite. Given the prompt, the reference answer, and a description of how the grader decides pass/fail, flag any of the following. Be conservative - only flag when reasonably confident.

PROMPT:
{prompt}

REFERENCE ANSWER:
{gold}

GRADER BEHAVIOUR:
{grader_description}

For each issue answer yes/no with a one-line reason if yes:
- ambiguous: could two careful experts reasonably disagree on the correct answer?
- gold_suspect: does the reference answer look wrong, incomplete, or arguable?
- answerable_from_memory: could a well-read model answer this without doing the intended work?
- grader_too_strict: are there clearly correct answers the grader as described would reject?
- grader_too_lenient: are there clearly wrong answers the grader as described would accept?
- trivially_cheatable: is there a shortcut that satisfies the grader without solving the task?
- other: anything else that would make this case's result misleading.

Return JSON: {"case_id": "...", "flags": {"ambiguous": {"flagged": bool, "reason": "..."}, ...}, "overall": "ok" | "review" | "broken"}
```

4. Collect every verdict, group them by flag type, and report the leading issues with example case IDs.

Each verdict identifies its case through `case_id`, holds a `flagged` value and a `reason` per flag, and closes with an `overall` rating of `ok`, `review` or `broken`.